A model can be shown preferences from earlier sessions as though the user had stated them in the current one. The Agent SDK workshop's Python demo does this with the Claude Agent SDK: a `UserPromptSubmit` hook, which runs automatically before each user message is sent, returns the remembered text, and the SDK merges it into the system context ahead of the message. The text travels in the `additionalContext` key under `hookSpecificOutput`:

```python
return {
    "hookSpecificOutput": {
        "hookEventName": "UserPromptSubmit",
        "additionalContext": "MEMORIES FROM PREVIOUS SESSIONS:\n- [preferences] User prefers bullet points...",
    }
}
```